**Q: If we restrict Claude Desktop extensions to an approved list, can our engineers still hand around `.mcpb` files for in-house tools? And is the restriction already active?**

With the desktop extension allowlist on (Team and Enterprise plans), members can install only the listed extensions, and only from the directory. They can't install other directory extensions or any extension from an `.mcpb` file, even one built in-house. Upload the extensions your organization builds and add them to the list.

The allowlist is off by default, unless your organization's configuration turns it on. Order matters when you enable it: build the list first and turn the allowlist on afterward, so that members keep the extensions they need.